**Design expectations of the MCP Events extension**

The Events extension of the Model Context Protocol (SEP-3415, created 2026-10-05) expects clients and agents to be designed to tolerate out-of-order and duplicate events. An agent that needs stronger guarantees should read authoritative state with tools and should not rely solely on event payloads. Servers have their own route to stronger guarantees: the cursor, which marks a position in the event stream, is opaque, so it can encode whatever the server needs.